The cold-start-interview skill in Anthropic's commercial-legal plugin ingests seed documents (a team's templates and signed agreements) in four steps. Claude reads the templates first to extract starting positions, then reads the signed agreements to extract the actual terms. Third, it computes the delta between signed terms and the templates or stated positions, a difference the skill calls "the real playbook." Fourth, it looks for patterns by agreement type and counterparty size. The skill notes that teams often have different effective fallbacks for enterprise versus startup counterparties, or for vendor versus customer paper.